**The desk_agent latency sweep**

The `desk_agent` latency sweep is the set of runs behind the Claude Cookbooks latency cookbook. In each round, the cookbook's authors ran every task once per setting in a shuffled order. They left out some attempts, such as those whose first call found the cache cold, and `results/README.md` lists and counts them. Each batch's system prompt began with a one-line session label, new in every round, so batches didn't share a cache. The label also set each batch's shuffled order. The notebook's `run_task()` doesn't add the label.